**Getting a resume, CV, cover letter, paper or slides as a PDF with Claude**

Someone who wants Claude to hand back a resume, CV or cover letter as a PDF can find a plugin for that job in the Claude marketplace. The same plugin covers a paper or a set of slides. It is called LaTeX to PDF, after the LaTeX typesetting language from which the PDF is compiled, and its address is claude.com/marketplace/plugins/latex-to-pdf.